# How to start raw recording with the Zoom Meeting SDK on Windows

The Zoom plugin, a partner-built Claude plugin in Anthropic's knowledge-work-plugins repository, includes a Windows reference for the Zoom Meeting SDK. These steps follow its pattern for starting raw recording.

**1. Make sure the app qualifies.** Raw data access requires one of four things: host status, co-host status, recording permission from the host, or a recording token (`app_privilege_token`).

**2. Supply the token at join time if you rely on it.** The `JoinParam4WithoutLogin` structure has an `app_privilege_token` field, described as the app privilege token for raw data. It is a `const wchar_t*`, like `userName` (display name), `psw` (meeting password), `vanityID` (personal link name), `customer_key`, `webinarToken`, `userZAK` (Zoom Access Key) and `onBehalfToken`. The `meetingNumber` field is a `UINT64`.

**3. Get the recording controller.** `IMeetingService` hands out feature controllers as pointers. `GetMeetingRecordingController()` returns an `IMeetingRecordingController*`, and the sibling getters `GetMeetingVideoController()`, `GetMeetingAudioController()`, `GetMeetingParticipantsController()` and `GetMeetingChatController()` return their matching interfaces. Check the pointer for null.

**4. Check, then start or request.** Call `StartRawRecording()` only when `CanStartRecording(false, 0)` returns `SDKERR_SUCCESS`. Otherwise ask for the privilege and report failure.

```cpp
bool CheckAndStartRawRecording() {
    IMeetingRecordingController* recordCtrl =
        meetingService->GetMeetingRecordingController();
    if (!recordCtrl) {
        std::cerr << "Failed to get recording controller" << std::endl;
        return false;
    }

    SDKError canStart = recordCtrl->CanStartRecording(false, 0);
    if (canStart == SDKERR_SUCCESS) {
        SDKError err = recordCtrl->StartRawRecording();
        if (err == SDKERR_SUCCESS) {
            std::cout << "Raw recording started" << std::endl;
            return true;
        } else {
            std::cerr << "StartRawRecording failed: " << err << std::endl;
            return false;
        }
    } else {
        std::cout << "Need host/cohost/recording permission" << std::endl;
        recordCtrl->RequestLocalRecordingPrivilege();
        return false;
    }
}
```

The function returns true in one case only, when both the check and the start succeed.